**Assigning and unassigning Zoom Contact Center roles**

Taking a role away from a user in Zoom Contact Center needs both IDs in the path: `DELETE /contact_center/roles/{roleId}/users/{userId}`, with the operation ID `deleteRoleUser`. Giving out a role and checking who holds it put only the role ID in the path. Both of those requests go to `/contact_center/roles/{roleId}/users`, where POST assigns the role and GET lists its users. The API reference of the partner-built Zoom plugin (anthropics/knowledge-work-plugins) names these two `assignRoleUsers` and `getRoleUsers`.